**Q: I learned prompting from older guides that pushed XML tags and "You are an expert..." openers. My sense is those matter less now. True?**

Anthropic's article "Best practices for prompt engineering for 2026," published November 10, 2025, agrees with you. It names both techniques as popular with earlier AI models and less necessary with models like Claude, without tying that statement to one version. XML tags wrap parts of a prompt to add structure and clarity. Role prompting defines an expert persona or perspective in the query.

The article stops short of calling them useless. It says you may still encounter them in older documentation or find them useful in specific situations, such as needing absolute certainty about content boundaries or building an application that requires a specific persona.